**I've got a file ID from a chat message. Could you show me the curl command to save the file with the Compliance API?**

For an ID from a message's `files` array, returned by Get chat messages in the Claude Enterprise Compliance API, request the `content` path with a Compliance Access Key that has the `read:compliance_user_data` scope:

```bash
curl --fail-with-body -sS \
  "https://api.anthropic.com/v1/compliance/apps/chats/files/claude_file_01UaT9wBcDfGhJkLmNpQrSv7/content" \
  -H "x-api-key: $ANTHROPIC_COMPLIANCE_ACCESS_KEY" \
  -H "anthropic-version: 2026-10-21" \
  --output "dashboard_mockup_v1.pdf"
```

Substitute your own file ID and output name. If the ID came from `generated_files`, which lists files the assistant created through tool use, change the `files` path segment to `generated-files`. An Admin API key won't work here and gets 403 Forbidden.